`"eager_input_streaming": true` is written directly in a Claude API tool definition, as a sibling of `name`, `description` and `input_schema`. It is not placed inside the schema. On a streamed request it disables input buffering for that tool, and the client must then be able to handle invalid JSON.

```json
{
  "name": "write_file",
  "description": "Write text to a file",
  "eager_input_streaming": true,
  "input_schema": {
    "type": "object",
    "properties": {
      "path": {"type": "string"},
      "contents": {"type": "string", "description": "Full file contents"}
    },
    "required": ["path", "contents"]
  }
}
```